**How to know whether a prompt works**

Writing a prompt for Claude does not reveal whether the prompt is effective; that stays unknown until the prompt is measured objectively. Editing it without measurement is guesswork, since nothing shows whether a new wording helped. Scoring Claude's responses to a set of sample inputs replaces that guessing with numbers and makes improvement systematic. The process that supplies those numbers is the prompt evaluation workflow, or eval workflow, covered in Claude Academy's course "Claude with Google Cloud's Vertex AI".